**Q: Can I book freight with the Flexport plugin for Claude? If so, what are the tools called?**

Booking is part of what the plugin covers. The Claude marketplace listing for Flexport says that the plugin helps users create freight bookings, and two of its 16 listed tools are booking tools: `rates_instant_book` and `rates_book_without_rate`. Both begin with `rates_`, the prefix that they share with the six quote and pricing tools, such as `rates_request_rate` and `rates_search_instant_price`. The other eight tools are five network search tools, the shipment tools `browse_shipments` and `track_shipment`, and `list_active_company_users`.